**Artifact tool in Claude Code: still capped at 16 MiB per page?**

No, that figure is out of date. Claude Code 2.1.348 changed the Artifact tool to publish pages and files of up to 23 MiB. Before that release there were two separate limits: 16 MiB for pages and text files, and 15 MiB for other files. Both were raised to the same 23 MiB. A 20 MiB file, for example, would have been over either of the earlier limits, and it fits within the limit in 2.1.348.